**`sandbox.filesystem.denyRead` in Claude Code: which file, what format, and what happens if I never set it?**

Any of the four settings files accepts it: user (`~/.claude/settings.json`), project (`.claude/settings.json`), local (`.claude/settings.local.json`), or the managed settings your organization deploys. The value is an array of path strings:

```json
{
  "sandbox": {
    "filesystem": {
      "denyRead": ["~/.pgpass"]
    }
  }
}
```

The key has no value by default. Without it, commands running in Claude Code's sandbox get the default read access, and that default already leaves out common credential locations. You add `denyRead` entries for sensitive paths that the default policy still exposes, such as the `~/.pgpass` file above.